**Question.** My Ruby chat page sits blank until Claude has written its whole answer, then dumps everything at once. Users think it's frozen. Is there a way to show the reply while Claude is still producing it?

**Answer.** Yes, this is called streaming. In the Anthropic Ruby SDK, call `client.messages.stream` with `model:`, `max_tokens:` and `messages:`. The return value is a stream object, and you read the reply through its helper methods.

```ruby
stream = client.messages.stream(
  model: :"claude-opus-5-6",
  max_tokens: 64000,
  messages: [{ role: "user", content: "Describe a lighthouse at dusk" }]
)

stream.text.each { |text| print(text) }
```

Here `client` is your SDK client. `stream.text` hands you the text piece by piece, and `stream.accumulated_message` waits for the end and returns the message. When you use both, call `stream.text` first.